**My Claude Code plugin check printed some warnings, but my script treated it as a success. Doesn't a warning from `claude plugin validate` mean a nonzero exit?**

Not by default. `claude plugin validate` prints the file it validated, any errors and warnings with their paths, and a verdict line, and the exit code follows that verdict. Exit `0` goes with either `Validation passed` or `Validation passed with warnings`, and it means the manifest loads.

Under `--strict`, which treats warnings as errors, exit `0` tells you more: the manifest loads and there were no warnings either.

```bash
claude plugin validate ./my-plugin --strict
```